Halfway through a long eval of an appliance-manual translator, a teammate edited the settings file. Now nobody is sure which Claude model produced which translation, and the adapter copies one name from the current settings onto every run.

The hillclimb state schema (v2) records this per run. Each `RepResult` in `state.json` describes one repeated run (rep) of a test case, and its optional `model` field holds the id of the model that produced that rep. The value comes from the response, so the harness should save the id from each response and the adapter should write that saved id.

```json
{ "rep": 0, "scores": { "accuracy": 9 }, "model": "<id from this rep's response>" }
```

A `Variant` also has a `model` field that lists the distinct values across rows, and the report shows a "mixed" chip when there is more than one.